"It says everything is generated, so where is my single document?" A medical writer asked this after a drafting session for a drug study ended with a list of checkmarks. She had three separate Markdown files and wanted one to circulate.

The clinical-trial-protocol skill in Anthropic's anthropics/life-sciences repository splits writing from assembly. Step 4, the operations and statistics subskill, generates the final protocol sections but leaves them unconcatenated. At that point the text sits in `waypoints/02_protocol_foundation.md`, `waypoints/03_protocol_intervention.md` and `waypoints/04_protocol_operations.md`.

The user must proceed to Step 5 for the final concatenation. Step 5 creates `waypoints/protocol_complete.md`, the final concatenated protocol. The example summary at the end of Step 4 names this as the first next step: "Proceed to Step 5 to concatenate all sections into final protocol".